**Q: My idea is to have servers send their Server Card during the initial connection, by changing how the MCP handshake works. Should I bring that to the Server Card WG?**

A change to the handshake falls outside what that group can take on. The charter of the MCP Server Card Working Group places changes to the Model Context Protocol initialization handshake out of scope, and does the same for changes to the transport layer. The group does specify how a Server Card document gets discovered, with a well-known URL or resource-based discovery given as examples, so a discovery proposal that leaves initialization and transport untouched fits its remit. Expanding the group's scope requires Core Maintainer approval.